**Q: One Core Maintainer has agreed to back our MCP interest group. Is that enough?**

Not by itself. In the Model Context Protocol (MCP) project, a group and its leadership must be sponsored by at least two Core Maintainers or by one Lead Maintainer. With a single Core Maintainer on board, you still need either a second Core Maintainer or a Lead Maintainer. The requirement is the same for interest groups and working groups. Note that the sponsorship covers both the group itself and the people who lead it, who are called Leads in a working group and Facilitators in an interest group.